Unnecessary check-ins are a behavior that developers may see when Claude Opus 5.6 runs agentic tasks, meaning multi-step work that the model carries out with tools. In these tasks the model can be more cautious than the job calls for. One form is pausing because a step has a minor side effect. Another appears when Claude Opus 5.6 reads a warning from a different agent, treats it as a binding rule, and leaves the work unfinished. An application that calls the Claude API directly can address these check-ins with added system prompt text.